**All my background jobs in this conversation are done. Can I drop the wait tool from `tools` now to tidy up the request?**

Keep it. With async tools on the Claude API, a request must include the wait tool entry whenever its `messages` contain a running result (the immediate "still working" answer to a slow call) or a late result (output sent afterward). That rule holds even after every call has ended.

The pattern is to declare it on the conversation's first request and repeat it on each later request that sends `tools`:

```json
{ "type": "wait_20261101", "name": "wait", "max_wait_seconds": 600 }
```

Starting early matters too. Introducing the entry partway through changes `tools`, and that change affects prompt caching and preserved thinking.